**I copied `client.messages.count_tokens` from a Python example into my TypeScript project. Is that the right method name for counting Claude tokens there?**

The Anthropic TypeScript SDK spells the method in camelCase: `client.messages.countTokens`. You await it and pass an object with `model` and `messages`. The result field keeps its underscore, so the count is read from `.input_tokens`.

Given an SDK `client`, the code is:

```typescript
const model = "claude-opus-5-6";
const resp = await client.messages.countTokens({
  model,
  messages: [{role: "user", content: "Draft a release note."}],
});
console.log(resp.input_tokens);
```

This method is the TypeScript route to the Claude API's `count_tokens` endpoint, `POST /v1/messages/count_tokens`. Token counts differ by model, so pass the model ID that your inference calls will use.